Carta Healthcare's Hannah Glaser, Applied AI Applications Manager, put a figure on the time saved by placing clinical abstractors' feedback directly into Claude prompts: "What used to take months of engineering and QA per registry now ships in a week." A registry is a collection of standardized data on patients who share a diagnosis, procedure or condition, and abstractors are the specialists who prepare that data from charts. Her remark concerns the Lighthouse platform and appeared in an Anthropic article dated April 8, 2026.